**Q: I shared a Claude Data dashboard with coworkers and they're all being told to connect the data source themselves. Most of them don't have that connector. What gives?**

That is what happens when Live sharing is turned off for your organization. Live sharing, a Claude Data beta feature, decides whether a dashboard can show results from the connection of the editor who shared it to people in your organization who lack that connector. Without it, people opening the dashboard are asked to connect the data source on their own.

It is on by default on Team plans and off by default on Enterprise plans. An admin can change it in Organization settings > Artifacts, under Data in Templates.